On October 20, 2026, one feature moved out of beta for Claude Enterprise organizations: inference hooks. Anyone checking the feature's maturity should keep the scope attached to the date. The out-of-beta status is stated for Claude Enterprise, so an administrator of such an organization can treat inference hooks as past their beta period.